**Q: How do we buy fal, and does our existing Anthropic commitment count toward it?**

fal, the generative media platform behind the Claude-powered fal Agent, is available through the Claude Marketplace. An organization that has an existing Anthropic commitment can apply that commitment to the purchase there. The marketplace listing puts it this way: "If you have an existing Anthropic commitment, you can apply it here." That option is conditional on already holding such a commitment. To work out the right path for your organization, the listing's advice is "Contact our team."